Gaps of twenty or thirty minutes between requests are longer than the 5 minutes for which Claude's prompt cache keeps an unused prompt prefix by default. A developer whose traffic looks like that can choose a lifetime of 1 hour and accept a higher cache write price in exchange. Among the prompt caching options on Claude Platform, this one is the 1-hour duration.